**Letting users retitle a conversation as often as they like**

Marcus is adding an editable title to the chat app that his agency built on Claude. He worries that a user who changes the name several times will break something, so he sketched a separate lookup file of IDs and names.

The Python Agent SDK makes that file unnecessary. `rename_session(session_id: str, title: str, directory: str | None = None) -> None` renames a session by appending a custom-title entry. Repeated calls are safe, and the most recent title wins. The function is synchronous and returns nothing. `session_id` is the session's UUID, `title` must be non-empty after stripping whitespace, and omitting `directory` searches all project directories.

```python
from claude_agent_sdk import rename_session

sid = "550e8400-e29b-41d4-a716-446655440000"
rename_session(sid, "Spring campaign draft")
rename_session(sid, "Spring campaign final")  # this title wins
```